`output_config.format` replaces the deprecated `output_format` parameter for structured outputs when code moves from Claude Opus 4.5 or Opus 4.1 to Claude Opus 5.6. The old parameter fails in some forms only. In the request body, it returns a 400 error unless the `structured-outputs-2025-11-13` beta header is added. As a schema dictionary in the Python SDK v1.0 and later, it raises a `TypeError`. As a Pydantic model passed to `parse()` or `stream()`, it works with no change and no beta header, because the SDK sends it as `output_config`.